# Counting the cost of an image cap: headroom in numbers

A furniture-repair assistant on the Claude API lets users attach photos, and the product limits a request to 20 user-turn images. It runs on Claude Mythos 5.2, a model with preserved thinking, where removing anything from an earlier turn invalidates the `thinking` blocks after that point.

A client-side cap is for cases where it cannot be avoided. The preferred option is to downscale each photo at ingestion so that the whole history of images stays affordable, which is the only choice that loses nothing. The Files API is no substitute: a `file_id` keeps bytes stable when a URL would be re-fetched or an upload re-encoded, but the image costs the same tokens.

When the cap must exist, the stripped set is computed from the append-only history alone, and each strip goes down to the cap minus a headroom. This Python function is application code, and 20 and 5 are this example's values:

```python
def images_to_strip(image_ids, cap=20, headroom=5):
    kept, stripped = [], []
    for image_id in image_ids:      # full history, oldest first
        kept.append(image_id)
        if len(kept) > cap:
            n = len(kept) - (cap - headroom)
            stripped += kept[:n]
            kept = kept[n:]
    return stripped
```

With a headroom of 0, photo 21 removes one image, photo 22 removes another, and every new photo edits the history. With a headroom of 5, photo 21 removes six images and leaves 15. Photos 22 through 26 change nothing already sent, and the next crossing arrives at photo 27, so edits occur once every six images.

The function depends only on the stored list, so the same history always yields the same stripped set. Headroom lowers the frequency and nothing more: photos 21 and 27 each trigger an edit that costs the reasoning after it.